**Can I make plain `claude` open the screen with all my background sessions? I almost never want a fresh chat first.**

Yes. That screen is Claude Code's agent view (in research preview), which normally opens with `claude agents`, and a setting makes it the default. Start a regular `claude` session, run `/config`, and turn on **Open agents view by default**. If you'd rather not scroll through the menu, set the underlying key in one line:

```text
/config defaultToAgentsView=true
```

Then exit that session and run `claude` with no arguments. Agent view appears where a new conversation would have started.